An employee relocation service places staff in apartments that other tenants sublet. Its coordinators fill in a paper checklist for each sublease agreement, and a developer wants Claude to produce the summaries instead. She needs a way to state in code what matters.

Because Claude needs clear direction about which details belong in a summary, the key points can be defined as a Python list:

```python
details_to_extract = [
    "Parties involved (sublessor, sublessee, and original lessor)",
    "Property details (address, description, and permitted use)",
    "Term and rent (start date, end date, monthly rent, and security deposit)",
    "Responsibilities (utilities, maintenance, and repairs)",
    "Consent and notices (landlord's consent, and notice requirements)",
    "Special provisions (furniture, parking, and subletting restrictions)",
]
```

Each of the six strings names a category and spells out its items in parentheses. The list is an example for sublease agreements, so she can check it against the coordinators' checklist and adjust it to the information they want.